**Q: First time touching this SDK. What's the basic sequence of calls to get a C++ program into a Zoom Video SDK session on Linux?**

A: The quick start in the video-sdk/linux skill, part of the partner-built Zoom plugin for Claude in anthropics/knowledge-work-plugins, uses four steps. First, `CreateZoomVideoSDKObj()` creates the SDK object. Second, `initialize` takes a `ZoomVideoSDKInitParams`. Third, `addListener` registers a delegate. Fourth, `joinSession` takes a `ZoomVideoSDKSessionContext` and returns an `IZoomVideoSDKSession*`. The outline below leaves out the field assignments that the quick start makes on `init_params` and `ctx`.

```cpp
IZoomVideoSDK* sdk = CreateZoomVideoSDKObj();

ZoomVideoSDKInitParams init_params;
sdk->initialize(init_params);

sdk->addListener(myDelegate);

ZoomVideoSDKSessionContext ctx;
IZoomVideoSDKSession* session = sdk->joinSession(ctx);
```